A script for a pet-adoption matching bot sorts its experiments newest first before writing the eval report's input. Now every comparison looks backwards, and the original prompt is presented as the winner.

Order carries meaning in the hillclimb eval report's `state.json` (schema `hillclimb/v2`). The first entry in `variants` is treated as the baseline. The winner is whichever variant id `summary.best_variant` names, and when that field is absent, the last variant is assumed. Reverse sorting broke both rules here. The script should list the baseline first, and name the winner explicitly whenever it is not the final entry:

```json
{
  "variants": [{ "id": "baseline" }, { "id": "v1" }, { "id": "v2" }],
  "summary": { "best_variant": "v1" }
}
```

Without that `summary` line, `v2` would be assumed best.